Hannah supplies uniforms to local businesses and has no data provider, so she wants to know where names of prospective customers would come from. For web research, the lead-finder skill in Anthropic's Small Business plugin lists six general sources. Industry association member directories come first, and the skill calls them "usually the single best source." The others are state and county business registries and license lookups, chamber of commerce member lists, review platforms filtered by category and geography, LinkedIn company search, and local news covering expansions, openings, and awards. These apply on the path the skill follows when Apollo is not connected. In Hannah's case, the member directory of an association that her target customers belong to is the place the skill rates most highly.